Typed models are the house rule at a property management company, so a developer needs the exact shape of what describes an uploaded lease template before she writes her upload reviewer.

Her company is on Claude Enterprise, the only kind of organization with Inference hooks. With **Check files** on (file checks are in beta), Anthropic sends her server a file frame, a request for a verdict on one upload. Its `file` object has five fields, written here as her own Python type:

```python
from typing import Optional, TypedDict

class FileInfo(TypedDict):
    file_name: str
    media_type: str
    size_bytes: Optional[int]
    sensitivity_labels: dict
    content: dict
```

`size_bytes` is an integer or null. The two objects are always present: `sensitivity_labels` records what Anthropic found when it looked for labels, and `content` carries either the file itself or the reason it isn't sent, as in `{"type": "not_sent", "reason": "not_enabled"}`.